**Q: We've got a managed UserPromptSubmit hook that redacts text, and I've been assuming it still scrubs whatever scripts print in Claude Code's Code Mode. Safe assumption?**

A: That assumption stopped holding in Claude Code 2.1.328. The release changed Code Mode so that it no longer runs UserPromptSubmit hooks on scripts' output. Managed hooks are included in the change, so yours gets no exception.

To redact what a Code Mode script outputs, use a PostToolUse hook with `updatedToolOutput`. That is the replacement Claude Code's changelog names for 2.1.328. A redaction step that lives only in a UserPromptSubmit hook won't be applied to script output on that version.